**Is a low advisor call rate on Haiku 4.5 a bug?**

*Logs show my executor barely touching the advisor. Something broken?*

Probably not. Claude Haiku 4.5 applies the advisor tool's default guidance conservatively, so it seldom consults the advisor, the higher-intelligence model that the tool (in beta) makes available mid-generation. Whether that hurts depends on the work. For research and lookup, the low rate is appropriate. For coding, it gives up quality, since a consult early in the task is reliably worth its cost and Haiku 4.5 passes it up. That gap is the reason Anthropic offers an alternative system prompt for Haiku 4.5 executors on coding workloads. If your traffic is predominantly coding or write tasks, use that prompt; if it involves substantial lookup, the alternative can cost accuracy.